**Memory versions with `operation: "deleted"`**

A `deleted` version, returned by the Claude API's beta List Memory Versions endpoint, records that a memory was removed from its memory store. Three of its fields are `null`: `content`, `content_size_bytes` and `content_sha256`. The size and hash of the deleted content are found on the preceding version, for as long as that earlier version is retained.

```json
{
  "operation": "deleted",
  "content": null,
  "content_sha256": null,
  "content_size_bytes": null
}
```